**Using Linear in a thread that started before it was connected**

A release discussion has been running in one thread since Monday. On Wednesday the admin connected Linear for Claude. Jun, a QA tester, wants the bugs in that long thread turned into tickets and is considering copying everything into a fresh thread first.

Copying isn't necessary. In Claude Tag, new threads pick up the Linear connector on their own, while in an existing thread a user has to ask Claude to use the service by name. A request such as "log these bugs" doesn't name the service, so Jun mentions Linear explicitly:

```text
@Claude use Linear to file tickets for the three bugs listed above
```

A thread started after the connector went live needs no such step to pick it up. In both cases the thread must be in a channel where the Linear connector is on.